**What `safeguards_storage` type `internal` does**

`inference_data_privacy.safeguards_storage`, when set to type `internal` through the Admin API, detaches a customer-owned Amazon S3 bucket and takes the workspace off Enterprise Frontier Safeguards (EFS), a beta feature of Claude Platform. The value is written as follows:

```python
{"safeguards_storage": {"type": "internal"}}
```

The change doesn't take effect right away. Once it does, the workspace's new Sealed Safety Data, which previously went to your bucket, goes to Anthropic-managed storage, unless the workspace returns to Legacy Zero Data Retention (ZDR).